Kwame is building an internal dashboard for a chain of veterinary clinics. He is sure the company has about 60 memory stores in the Claude API, yet his table shows exactly 20 rows every time.

Twenty is the default page size of the beta List Memory Stores endpoint (`GET /v1/memory_stores`). The optional `limit` query parameter sets the maximum number of stores returned per page, and its value must be between 1 and 100. Asking for the largest page looks like this:

```bash
curl 'https://api.anthropic.com/v1/memory_stores?limit=100' \
    -H 'anthropic-version: 2026-10-21' \
    -H 'anthropic-beta: agent-memory-2026-07-22' \
    -H "Authorization: Bearer $ANTHROPIC_API_KEY"
```

Since 100 is the ceiling, Kwame cannot request a bigger page once the clinics pass that count. He then has to send the response's `next_page` value as `page` to fetch the remaining stores.